**Q: Got a curl one-liner for listing service accounts on the Claude API? And do I just drop my key into it?**

Here is Anthropic's example call to the List Service Accounts endpoint in the beta organization API:

```bash
curl https://api.anthropic.com/v1/organizations/service_accounts \
    -H 'anthropic-version: 2026-10-21' \
    -H "Authorization: Bearer $ANTHROPIC_API_KEY"
```

Don't read the variable name literally. The value in `$ANTHROPIC_API_KEY` must be an OAuth access token with the `org:admin` scope, because this endpoint does not accept Admin API keys. Obtain the token with `ant auth login --scope org:admin` or through a workload identity federation rule. With no query parameters, the call returns up to 20 non-archived service accounts, newest first.